**Q: My code summarizes old messages when conversations get long. On Claude Fable 5.2 that now causes Messages API errors. What should I use?**

Use Compaction (beta), which replaces client-side compaction. Your own summarizer rewrites messages that precede thinking blocks, the encrypted records of Claude's reasoning. Preserved thinking, which applies to all API accounts on Claude Fable 5.2, rejects such modified requests by default. Client-side compaction is likely the most common reason integrations need to change.

Compaction can summarize older turns while keeping the most recent turns word for word. It can also build the summary in the background while your agent keeps working. If you run on Amazon Bedrock, Google Cloud Vertex AI, or Microsoft Foundry, check its availability there first.